**Q: Is there a setting in Claude's Message Batches API for things like clearing out function results? I'd like to turn it on together with compaction.**

The setting exists, but that pairing isn't allowed. On the beta `POST /v1/messages/batches` endpoint, each request's `params` accepts an optional `context_management` parameter, of type `BetaContextManagementConfig` or null. It lets you control how Claude manages context across multiple requests, such as whether to clear function results or not.

The `compaction` parameter is a separate configuration: when set on `POST /v1/messages`, it summarizes the conversation in `messages` into a `compaction` block. It cannot be combined with `context_management`, so a given request can set one of the two but not both.